An agent must already exist before Claude Managed Agents will start a session, which fixes the order of calls in Go: agent first, session second. The session's `Agent` field takes `anthropic.BetaSessionNewParamsAgentUnion{OfString: anthropic.String(agent.ID)}`, so there has to be an ID to put there. With the Anthropic Go SDK, that ID comes from `client.Beta.Agents.New()`.

```go
agent, err := client.Beta.Agents.New(ctx, anthropic.BetaAgentNewParams{
    Name: "Coding Assistant",
    Model: anthropic.BetaManagedAgentsModelConfigParams{
        ID: "claude-opus-5-6",
    },
    System: anthropic.String("You are a helpful coding assistant."),
})
if err != nil {
    panic(err)
}
```